**Key hints in Claude Code dialogs**

Key hints, the short labels in Claude Code dialogs that say what a key does, were changed to lower case in version 2.1.341, released December 9, 2026. One example of the new form is:

```
enter to confirm
```

Any script that looks for the old text of these hints needs to be updated.